**How long a Zoom authorization code lasts**

*Can I queue the code from the Zoom callback and trade it for a token in a batch job later?*

That approach goes against the guidance in the zoom-oauth skill of the partner-built Zoom plugin. The authorization code is the short-lived value your app exchanges for a token, and the skill states that Zoom authorization codes expire in 5 minutes. Its advice has two parts: exchange the code for a token immediately, and do not cache authorization codes. A batch job that runs more than 5 minutes after the callback would be holding an expired code. Do the exchange as soon as the code arrives, and let later jobs work with the resulting token.